**Claude made me an NDA standards guide and a file of instructions. Where does each one go?**

They go in different places within a Claude Project. Set it up in this order:

1. Create a new Project in Claude.
2. Upload the standards guide to Project knowledge, the documents Claude references in that Project.
3. Paste the instructions into the Project's custom instructions field.
4. Optionally, add your standard mutual NDA template so Claude has it for comparison reference.

After that, each review you run in the Project references your standards automatically. Only the template in step 4 is optional; the guide and the instructions form the core of the setup.